The `thinking` parameter, when left out of a Claude API request to Claude Opus 5, results in adaptive thinking, exactly as if `{"type": "adaptive"}` had been sent. Opus 4.8 and Opus 4.7 treated an omitted `thinking` as no thinking. Claude Opus 5 accepts `{"type": "disabled"}` only at effort `high` or lower, and pairing it with `xhigh` or `max` returns a 400. These Python SDK arguments form a valid pair on Claude Opus 5:

```python
thinking={"type": "disabled"},
output_config={"effort": "high"},
```